**Model coverage of on-demand compaction in the Claude API's Messages API**

On-demand compaction is in beta on select models. It returns a conversation summary when a request includes the `compaction` parameter. On the Claude API, the Messages API supports it with these models:

- Claude Fable 5.2, 5.1 and 5
- Claude Mythos 5.2, 5.1 and 5, plus Claude Mythos Preview
- Claude Opus 5.6, 5.5, 5, 4.8, 4.7 and 4.6
- Claude Sonnet 5.6, 5.5, 5 and 4.6
- Claude Haiku 5.5